**Do I have to put my API key in the code when using Anthropic's Python or TypeScript SDK?**

You don't have to. The evaluation set of the Claude Cookbook guide "Retrieval augmented generation" (July 2, 2024) describes two ways to supply the key in the Anthropic Python and TypeScript SDKs. You can pass the API key as a parameter when you create a new Anthropic client. If you don't provide it explicitly, the SDK defaults to the `ANTHROPIC_API_KEY` environment variable, so setting that variable lets you create the client without passing a key in your code.